The README of Claude for Law School Clinics, the `legal-clinic` plugin in Anthropic's claude-for-legal repository, does not pick an account tier for clinics. It treats the choice between Team and Enterprise, as it bears on client confidentiality, as an open question that each clinic's IT and ethics review has to settle. Alongside that, it states that the desktop architecture of Cowork (Claude Cowork, one of the products in which the plugin can be installed) processes data locally.